**Set Spend Limit in the Claude API**

Set Spend Limit is a method in the beta organization part of the Claude API, called as `POST /v1/organizations/spend_limits`. It configures a spend limit, meaning a cap on metered spend that applies to one scope and one period. The scope says who or what is capped: a member, a workspace, or the organization. The period says how long the window is. Claude Enterprise organizations use the method for `user` limits. Claude Console organizations use it for `organization` and `workspace` limits, which are in an early access preview.